Customers of a hotel-booking service started getting oddly routed replies on a Tuesday when nobody had released anything. Luis, the backend developer, eventually found that a colleague had tried an experimental prompt an hour earlier.

The service runs on Managed Agents, and its code passed `agent=AGENT_ID` to `sessions.create`. That plain string selects the latest version, so the colleague's `agents.update` reached live traffic on the very next session. Any key in the workspace can make that call.

Production callers should pin to an explicit version instead. In the beta Python SDK:

```python
session = client.beta.sessions.create(
    agent={"type": "agent", "id": AGENT_ID, "version": 1},
    environment_id=ENV_ID,
)
```

With the pin in place, new versions stay invisible to production until someone promotes one. Luis's colleagues can create v2 or v10, and those versions sit on the server without traffic until the pinned number changes.